A senior analyst at a fitness app answers retention and funnel questions the same careful way every week, and she wants an AI agent to follow her habits instead of improvising.

Anthropic's analytics agents use a runbook skill for this, as the data team described in its June 3, 2026 article "How Anthropic enables self-service data analytics with Claude." A skill in Claude Code is a folder of markdown read on demand. The runbook skill encodes the process a senior analyst would follow: clarify the question, find sources via the knowledge skill (a router to the semantic layer and domain reference files), run the query, and loop the result through adversarial review sub-agents. It also bundles a dozen reusable analysis patterns, such as retention curves, rate decomposition and funnel analysis, so common requests don't get reinvented each time.